**Forum answer: "The Claude model I want isn't offered with Azure hosting in Microsoft Foundry"**

*Question.* I followed the usual advice and planned on Hosted on Azure for my Claude deployment in Microsoft Foundry, but I want Claude Opus 5.6. What are my choices?

*Answer.* The advice is sound, since Hosted on Azure is the recommended hosting option for most workloads, but that option covers only some Opus, Sonnet, and Haiku models. Claude Opus 5.6 is hosted on Anthropic only. The Hosted on Anthropic option, which offers every Claude model available on Foundry, exists for this case: a workload needing a model or feature that is available only there.

Before switching, compare what changes.

1. **Deployment type.** Azure hosting lets you pick Global Standard or US Data Zone Standard. Anthropic hosting has Global Standard and nothing else. If US Data Zone Standard is what you need, choose a model hosted on Azure instead.
2. **Infrastructure.** With Azure hosting, Anthropic processes prompts and completions on Azure infrastructure and stores retained content there, including content that its safety systems flag for Anthropic's review. Even then, operational data with no prompts or completions in it (safety classifier scores, identifiers, usage and billing data) sits on Anthropic's systems outside Azure. With Anthropic hosting, inference runs on Anthropic infrastructure.

One thing stays the same. Using Claude through Foundry places you under Anthropic's data use terms (https://www.anthropic.com/legal); Anthropic is an independent processor for Microsoft and provides its safety and data commitments. If you have data retention or HIPAA requirements, read the data handling rules for Claude in Microsoft Foundry before sending data. Check the data retention requirement of Claude Opus 5.6 before deploying that model.